**`WorkspaceRateLimitValue` and `WorkspaceRateLimitUpdateValue` (Claude API)**

`WorkspaceRateLimitValue` and `WorkspaceRateLimitUpdateValue` are two objects defined in the Claude API reference for workspace rate limits. They are listed under the headings "Workspace Rate Limit Value" and "Workspace Rate Limit Update Value":

```
WorkspaceRateLimitValue object
WorkspaceRateLimitUpdateValue object
```

Next to them, the reference defines `WorkspaceRateLimitType`, the rate limiter type, whose values include `input_tokens_per_minute` and `fast_otpm`.